Platform Help, a service of the Medidata connector in Claude that is open to all Medidata platform users, handles questions about Medidata products using Knowledge Hub documentation. Example questions include:

- "How do I create a derived dataset in Data Connect?"
- "How do I configure edit checks for Rave EDC?"
- "When is the last release of Clinical Data Studio and what features did it include?"
- "We need to import external lab data into Data Connect. How do I do this and ensure alignment with our SOPs?"